Self-hosted Claude Managed Agents is available by request, and the request goes to your Anthropic account team. Contacting that team is how access is requested. A person who already belongs to a Claude Console organization with access can sign in to the Claude Console at https://platform.claude.com and switch to that organization.